Priya administers her company's Claude Console organization and is inviting two groups. Front-end contractors only need to work in Claude Code, while the backend team also builds services on the Claude API and needs keys for those.

When inviting Claude Code users to a Claude Console organization, the admin assigns one of two roles, and the roles differ in which API keys a user can create:

- **Claude Code** role: users can only create Claude Code API keys.
- **Developer** role: users can create any kind of API key.

Priya opens the Members page at platform.claude.com/settings/members and clicks **Invite to organization**. She gives the contractors the Claude Code role, which limits them to Claude Code API keys. The backend engineers get the Developer role, so they can create keys for their own services too.